InvokeModel is the only route to Resumable Messages on Amazon Bedrock (bedrock-runtime); Converse does not support it. Resumable Messages, Claude's feature for resuming a paused turn, is in beta on both Amazon Bedrock and Amazon Bedrock (bedrock-runtime). The two share one more restriction: on neither of them is the feature available in AWS GovCloud.